A stargazing app keeps calling its forecast function with no city at all. The developer's handler fires the moment Claude's stream announces a lookup, and the arguments at that point are `{}`.

In a Claude Messages API stream, `content_block_start` carries only an empty shell of the block, which later `content_block_delta` events fill in. The shell differs by block type:

```json
{"type": "text", "text": ""}
{"type": "thinking", "thinking": "", "signature": ""}
{"type":"tool_use","id":"toolu_01T1x1fJ34qAmk2tNTrN7Up6","name":"get_weather","input":{}}
```

Text and thinking blocks begin with empty strings. A `tool_use` block, Claude's request to call a tool, already has its `id` and `name`, but its `input` is an empty object. The app should store the `id` and `name` from the start event, gather the arguments from the `input_json_delta` deltas that follow, and run the call only when the stop reason is `tool_use`.